A virtual sensory board for children with autism or sensory processing needs, which turned a phone into an accessible therapeutic tool, and an Australian land-sales marketplace with property listings and full transaction capabilities were both made by users of the same app builder. Anthropic's case study gives them as examples from Vibecode, the Claude-powered platform whose users have also produced retail platforms, health and fitness trackers, AI-powered applications, internal business tools, and wellness apps.